Before approving an afternoon of automated changes, the manager of a hotel-concierge chatbot team asks what the tool will do and in what sequence. The bot is built on the Claude Messages API, and its code may be invalidating `thinking` blocks by editing earlier history. Under preserved thinking, such a block holds only while the `system` prompt, `tools`, and prior messages stay the same.

The team plans to run `/claude-api preserved-thinking-migration`, a subcommand of the `claude-api` skill in Claude Code. It proceeds through five steps in a fixed order:

1. **Scope** establishes whether the integration is affected.
2. **Find** lists where the code edits the prefix.
3. **Measure** shows which conversations lose blocks.
4. **Fix** replaces each edit and measures again.
5. **Report** sums up causes, changes, and counts.

Its test requests and replays are billed, and it asks for approval first.